**How interview answers steer the other skills in the Product Counsel plugin**

In Anthropic's product-legal (Product Counsel) plugin, part of the anthropics/claude-for-legal repository, several answers given during the `cold-start-interview` skill become inputs to other skills. These include `/launch-review`, the triage skill `/is-this-a-problem`, and `/marketing-claims-review`.

The practice setting comes first. It feeds the escalation matrix, the routing scheme that every skill in the plugin uses. In-house users are asked about routing to the GC (general counsel). For a solo practitioner, "escalate" is mapped to "consult outside counsel," and a clinic routes to a supervising attorney.

Risk appetite determines severity. These questions feed `/launch-review` and `/is-this-a-problem` by setting what counts at the company as a P0 blocker, an issue that stops a launch, versus an FYI. Claude asks where leadership sits on a conservative / middle / aggressive scale and whether any category differs. It also asks whether the posture is "move fast and defend later" or "get it right before we ship," and whether that varies by product area.

A group of questions headed "What keeps you up at night?" shapes the launch memo. The user describes the realistic worst case of a launch going wrong: not simply "someone sues us," but who, for what, and whether it would stick. The user also names what the GC asks about in every launch review, and those recurring questions become mandatory checks on every `/launch-review` memo.

Finally, the escalation question identifies who signs off on a launch risk above policy calibration, a marketing claim that needs scrutiny, a novel issue, or a decision above the user's authority. A name, a role or "I decide myself" are all accepted. With that answer, all three skills named above know when to say "you can handle this" and when to say "loop in [X]."